Saving a conversation right after its last turn can lose a summary that Claude is still writing. A Python program avoids that with a final step after the loop: if the `Future` for the summary request is outstanding, it waits on the result and replaces the summarized messages before storing or resuming the history.

```python
if pending is not None:
    swap_in(history, pending.result(), sent)
```

Here `swap_in` is the program's own function, which replaces the first `sent` messages when `stop_reason` is `"compaction"`. This is how a background compaction loop, in beta on the Claude API, finishes.